A game studio's localization agent keeps its own tally of tokens left and lowers the number it reports to Claude after every API call. Translation runs end well before the allowance should be gone.

The reported number is `remaining`, a field of the `task_budget` object in `output_config`. Task budgets are a Claude API beta feature (header `task-budgets-2026-03-13`) that gives supported models such as `claude-opus-5-6` a token countdown across an agentic loop. The server already counts tokens in the messages being sent. Lowering `remaining` while resending those messages gives the model an under-reported budget, so the countdown falls too fast.

The developer should stop decrementing `remaining` per request. The spent-token figure behind it changes only when his code replaces the history, for example by compacting old messages into a summary. Between those replacements, the figure stays fixed however many tool calls the agent makes.